**Whole-tool `Bash` allow rules and protected files**

A whole-tool `Bash` allow rule, one that allows the entire Bash tool, lost part of its reach in Claude Code 2.1.287 on October 1, 2026. Such rules, and hooks that allow a call, were changed to prompt for shell writes to files that Claude Code's file tools refuse outright, where the alternative would have been to run them. Those files are the Anthropic profile store and the host credentials file.